A transcript may remain in an Enterprise Frontier Safeguards (EFS) bucket past its expiry day. It first becomes a noncurrent version for 3 more days, Amazon S3 rounds each step up to the following midnight UTC, and the actual removal runs in the background. The count starts from a limit of 1 to 28 days, which should stay at its default of 28 unless Anthropic provides a different number. Review summaries use that limit or `ReviewExpiryDays`, whichever is shorter. The CloudFormation parameter is `TranscriptsExpiryDays`.